**Q: We're a lot of releases behind on a Zoom SDK. I assume the Zoom plugin's workflow makes us upgrade one release at a time, every single patch?**

It doesn't require that. The SDK Upgrade Workflow in the partner-built Zoom plugin (anthropics/knowledge-work-plugins) splits an upgrade into stages called hops. Its default strategy says that patch and minor jumps can often be grouped, while major changes should be isolated into dedicated hops.

The recommended hop pattern is:

1. `current -> next safe checkpoint`
2. `checkpoint -> next major boundary`
3. Repeat until latest

Grouping applies to how the hops are planned. The workflow's operating rules still say to always process the intermediate releases between the customer's version and the target.